**Team profile: Qonto's AI Lab**

The AI Lab at Qonto, a European financial services company, had 15 people when it built AI agents into the Qonto app in late 2025. The agents were meant to take over repetitive financial admin for business customers: preparing payroll transfers, drafting invoices and answering questions about the numbers. Anthropic's customer case study on Qonto names AWS as the partner and notes that the agents' most complex work runs on Claude through Amazon Bedrock.

**Pace.** Work began in November 2025. Six weeks afterward the first agent was out, with several thousand beta customers. Sophie Cornay, the lab's Business Unit Manager, gave part of the credit for that pace to the legal, risk and security teams at Qonto, because they co-built the solution.

**Model practice.** The lab did not send every step to the same model. It routed by complexity, weighing latency, performance and cost for each step. Claude Opus 4.5 and Sonnet ran the agents' complex missions, and smaller models, Haiku among them, took the simpler steps. Each new model release set off a fresh round of evals (tests of how well a model performs) so that every use case stayed on the best model.

**Internal tools.** The lab also uses Claude for its own work, and the tool varies by role. According to the case study, Claude Code is in daily use among the engineers. Product and design teammates spend their time mainly in Claude Cowork, and they use Claude Design as well.